`CLAUDE_AUTOCOMPACT_PCT_OVERRIDE` is one of the variables that a Claude Code cloud session sets by itself at startup. The value the session chooses overrides any value you define for that key in the cloud environment, the configuration the session runs in. As a result, adding `CLAUDE_AUTOCOMPACT_PCT_OVERRIDE` to the environment's variables has no effect on cloud sessions that use it.